How much a member used Cowork can be read from the Claude API's List User Activity endpoint (`GET /v1/organizations/analytics/users`, beta), given a Claude Enterprise plan and the `read:analytics` scope. The example response shows general counts (`message_count`, `action_count`, `dispatch_turn_count`, `distinct_session_count`, `artifacts_created_count`) and editing counts (`file_edit_count`, `sessions_with_file_edits_count`, `edit_tool_count`, `multi_edit_tool_count`, `notebook_edit_tool_count`, `write_tool_count`). It also shows three pairs: `connectors_used_count` with `distinct_connectors_used_count`, `plugins_used_count` with `distinct_plugins_used_count`, and `skills_used_count` with `distinct_skills_used_count`. The object grouping them is `cowork_metrics`.